The Admin role in a Claude organization is a prerequisite for setting up an app for Linked billing, the beta Claude Platform feature that lets customers pay for a product's Claude usage through their own organization. The requirement covers every setup step in the Claude Console, including creating the OAuth app and configuring its client authentication. The role must be held in the developer's own Claude organization.